A craft brewery's batch assistant, built on Claude Fable 5.2 through the Claude API, keeps its system prompt current by rebuilding it whenever the brewer moves to another tank. Its storage layer also alters old messages by accident on save and reload.

Both habits break preserved thinking, where each `thinking` block's `signature` records the `system` prompt, `tools` and earlier messages, and the API requires a match on replay. The remedy treats the transcript as the source of truth: later knowledge goes at the tail, never into the head. The storage bug is accidental, so it is simply removed. The tank change is deliberate, so it takes an append-only form, the kind Anthropic's own agent products use:

```json
{"role": "system", "content": "Active tank: 4 (was 2)"}
```

A plain message like this needs no beta on Claude Fable 5.2. Conversations already running keep the `system` from their last successful request.